A regional newspaper printer wants its pre-press team to test a layout-checking Claude plugin for a month while the other departments see nothing.

The Plugins API does this with installation settings, which control who can use an organization-owned plugin. Leave the organization-wide value at `not_available`, and give the test group its own value, such as `auto_install`, through `POST /v1/organizations/plugins/{plugin_id}/installation_settings/{target}` with the group's `rbac_group_` ID as `{target}`. Only that group's members get the plugin.

At month's end, set the organization-wide value, then `DELETE` the group's setting at the same path. A group's setting replaces the organization-wide value for its members instead of adding to it, so a forgotten `available` would keep them on `available`.

These calls need an Enterprise Admin API key with `write:plugins`. The API covers Claude Enterprise organizations, not Claude Console organizations or those with HIPAA readiness enabled.